**Q: I came across something called Amass in the Claude marketplace. What is it?**

The Amass Connector is a life sciences intelligence connector listed in the Claude marketplace. It brings six kinds of biomedical information into one place: publications, clinical trials, drugs, genes, regulatory approvals and patents. The listing calls the connector cross-linked, meaning that entities are linked across its data sources and not left in separate databases. Amass describes its product as "the biomedical intelligence layer for AI." The listing's tagline reads "Life sciences intelligence, unified — publications, trials, drugs, genes, regulatory approvals, and patents in one cross-linked connector," and the page carries an Add to Claude button.